A customer-support bot for a bicycle retailer has run on the same Claude model since launch. The team wants a newer model, and the developer's plan is to swap the model name in the config file and see what breaks. She worries about requests that start failing, and also about answers that change in quieter ways.

The `claude-api` skill has a subcommand for this move. The skill is an open-source Agent Skill, bundled with Claude Code, that gives Claude current reference material for the Claude API. As part of its Messages API coverage, the `migrate` subcommand gives step-by-step guidance for migrating to a newer Claude model. That guidance includes breaking changes and behavior shifts, which match her two worries.

She starts it by typing this in an environment where the skill is installed:

```text
/claude-api migrate
```